Hana is a data analyst who rarely writes configuration files. She wants the smallest possible rule for the hookify plugin and needs to know which lines she cannot skip.

The writing-hookify-rules skill, part of the hookify plugin in Anthropic's claude-plugins-official repository, gives this basic structure:

```markdown
---
name: rule-identifier
enabled: true
event: bash|file|stop|prompt|all
pattern: regex-pattern-here
---

Message to show Claude when this rule triggers.
Can include markdown formatting, warnings, suggestions, etc.
```

The part between the `---` lines is YAML frontmatter, and the markdown below it is the message body. On the `event` line Hana picks one of the five values shown. Three fields are required: `name`, `enabled` and `event`. A further field, `action`, is optional, which is why the basic template leaves it out; without it, the rule warns.